The Clarity AI plugin for Claude provides four tools. Their names, as listed in the Claude marketplace, are `search_securities`, `sfdr20_check`, `sfdr20_check_by_query` and `interpret_sfdr20_result`. The plugin as a whole lets users search investment funds by name, ISIN or CUSIP and receive simulated Article classifications under SFDR 2.0, the framework proposed by the European Commission.